**Q: My plan is to run the Zoom Meeting SDK for Web entirely in the frontend, with no server. That works, doesn't it?**

It doesn't. The Meeting SDK requires a signature from an authentication backend, and the Meeting SDK web reference in the partner-built Zoom plugin for Claude marks this auth endpoint as required. Zoom offers a sample backend to start from. You clone it, copy `.env.example` to `.env`, put your SDK credentials in `.env`, then install and start it:

```bash
git clone https://github.com/zoom/meetingsdk-auth-endpoint-sample --depth 1
cd meetingsdk-auth-endpoint-sample
cp .env.example .env
# Edit .env with your SDK credentials
npm install && npm run start
```

The frontend then passes the resulting signature as the `signature` value when it joins a meeting.